**AI diligence statements and credibility**

An AI diligence statement, the transparent account of how AI contributed to a deliverable and who is responsible for it, makes work more credible in most cases, provided it is specific. A specific statement shows that you were thoughtful about your process, that you verified the output, and that you are confident enough in the result to describe exactly how it was made. What erodes trust is vague or absent disclosure, especially if someone discovers the AI involvement later.